**Does switching Claude models affect access to uploaded files?**

Changing the model in a Messages API request doesn't take away file uploads, because every model has the Files API available. What still varies is file type support: a reference works on models that support that type, and images are supported on all current Claude models. Whichever model you pick, the request points to the upload from a `document`, `image` or `container_upload` block that holds its `file_id`.